The allowlist rule test for Security posture confirms that an unexpected editor triggers an alert in your security information and event management (SIEM) system. Choose a person who is able to attest and is absent from your list. That person attests to a control that has no attestation and whose result no one relies on, then clears the attestation. The choice of control matters, because the attestation can change its result until it is cleared. Allow time, as both activities can be slow to reach the Compliance API Activity Feed.